**Q: What really happens when I set `"enabled": false` on a toolset member? Is it hidden, or just blocked when called?**

It is taken out of the tools Claude receives. This holds for the computer use and browser use toolsets on the Claude Messages API, where members are switched in `configs`:

```json
{
  "type": "browser_toolset_20260801",
  "configs": { "javascript_exec": { "enabled": false } }
}
```

Your application runs every toolset call, so keep a guard in your handler: if Claude still names a disabled member, return an error `tool_result`.

One limit applies. A `configs` object that disables all members is rejected. When you want none of the toolset in a request, omit its entry from `tools`.